**Is the Claude Tag API read-only, or can I actually configure things in Slack with it?**

It can write as well as read. The Claude Tag API opened in beta on October 23, 2026, with endpoints under `/v1/organizations/claude_tag/`. At launch those endpoints could:

- read and change Claude Tag settings on Slack channels and on Slack workspaces
- show which settings apply in a given channel and where each one comes from
- attach Access bundles

Check your organization type before building on it. The beta was made available to Claude Enterprise organizations, and it was not available to Claude Platform (Claude Console) organizations. Calls use the `experimental-claude-tag-2026-10-21` beta header.